Context editing has no narrower model list than the platform's: all supported Claude models offer it. Examples include `claude-fable-5-2`, `claude-mythos-5-2`, `claude-opus-5-6`, `claude-sonnet-5-6` and `claude-haiku-5-5`. The feature clears chosen content, namely old tool results or earlier thinking blocks, from a growing conversation. It is in beta, and Claude API requests turn it on with the header `context-management-2025-06-27`.